**Getting a crash-free rate from Sentry**

The crash-free rate, Sentry's release health figure, is requested with `field=crash_free_rate(session)`; another example value for that parameter is `sum(session)`. Results can be shaped further with `groupBy`, `interval` and the relative time filter `statsPeriod`. The sentry-api skill in Anthropic's claude-tag-plugins repository points to the organization-level `sessions/` endpoint for this data, where `{org}` is the organization slug:

```
GET /api/0/organizations/{org}/sessions/?field=crash_free_rate(session)&statsPeriod=24h
```